One Messages API call turns retrieved context into an answer in the Claude Cookbook's basic retrieval augmented generation (RAG) pipeline, from the guide dated July 2, 2024. The request names `claude-haiku-5-5`, caps output at 2500 tokens, and carries the prompt in a lone `user` message. Only the text blocks of the reply are concatenated and handed back. Here `client` is an `anthropic.Anthropic` instance, and the Python function making this request is `answer_query_base(query, db)`.

```python
response = client.messages.create(
    model="claude-haiku-5-5",
    max_tokens=2500,
    messages=[{"role": "user", "content": prompt}],
)
text = "".join(block.text for block in response.content if block.type == "text")
```